**What's the Composer command for getting my PHP app onto Claude API version 2026-10-21?** I normally just refresh all dependencies with an update and call it a day.

Use `require` this time:

```bash
composer require "anthropic-ai/sdk"
```

That command upgrades the Anthropic PHP SDK, `anthropic-ai/sdk`, to version 1.0.0, the first PHP version to use Claude API version `2026-10-21`. Your usual habit isn't enough, because `composer update` alone stays within your current version constraint. After upgrading, update your code for the breaking changes in `2026-10-21` that affect it and for the changes the new SDK version needs, test against the new API version, and release everything together.